**A self-service portal that hands out Claude API keys**

An internal tools team wants a portal where any engineer clicks a button and receives a brand-new Claude API key. The team looks for a programmatic call to put behind the button and finds that key creation takes place in the Claude Console. The Admin API, the programmatic interface for managing an organization's members, workspaces, invites and API keys, can't create a key, so it can't automate this provisioning. It handles existing keys only.